**`storage_in_use`**

The error code `storage_in_use` appears in the Claude API beta reference with HTTP status 409. It reports that the bucket is already in use, or was in use recently. The documented remedy is to name a different bucket. Its `details` value is a `BetaStorageInUseErrorDetails` object, which repeats the code:

```
error_code: "storage_in_use"
```